**Side effects compared: what three `claude-api` subcommands touch**

Before running a coding tool on a shared project, it helps to know what it reads, writes and spends. Three subcommands of the `claude-api` skill in Claude Code differ on these points.

**`/claude-api preserved-thinking-migration` changes code and sends billed requests.** You open the repository that builds your requests, and it finds and fixes the places that edit the history before `thinking` blocks. Its test requests and session replays are real Messages API calls at the model's normal rates. The skill tells you the cost and waits for your approval. Replays request only a few output tokens and set `tool_choice` to `none`, which keeps tools from running.

**`/claude-api managed-agents-onboard` produces new code.** It scaffolds an agent for Claude Managed Agents (beta) by interviewing you. The interview covers the Agent configs versus Sessions model, an agent config template, environments and tools, and the session loop. It emits runnable code for your language.

**`/claude-api managed-agents-secure` changes nothing.** This subcommand comes with the skill bundled with Claude Code. Given an agent ID, which you add after the subcommand or provide when asked, it compares the agent's settings with the guide "Secure your Managed Agents deployment". After fetching the guide, it reads the agent, recent sessions, scheduled deployments, and the environments and vaults they use. It also searches files in the current folder for text that looks like a secret key unless you ask it not to, and it lists matching files by name only.